**Passing a "manual" permission mode to the Claude Agent SDK for TypeScript**

Priya is building a settings screen for a desktop coding assistant on the Claude Agent SDK for TypeScript. Her dropdown lists permission modes, and her users call the standard one "manual". She wrote a small function that rewrites `'manual'` to `'default'` before each value reaches the SDK.

That translation step is unnecessary from version 0.3.200, which added `'manual'` as an accepted alias for the `'default'` permission mode in SDK inputs. An alias is a second name for the same thing, so `'manual'` and `'default'` select one mode, not two.

Version 0.3.214 later made the `'manual'` alias accepted at every ingress. That release also changed `set_permission_mode` to reject unrecognized permission modes with an error instead of silently adopting them, so Priya's dropdown must send only recognized values.